A compaction response from the Claude API (beta header `compact-2026-09-04`) returns the block that summarizes older turns, but it doesn't report whether thinking in kept turns, the turns that follow the block, is still valid. On models with preserved thinking, such as Claude Fable 5.1, that answer comes one step later. The first request sent after the swap, with the compaction block in place of the summarized messages and the kept turns behind it, shows whether the kept thinking held.